Deep in a side discussion about a broken oven, a restaurant manager learns two things: the technician's preferred parking spot, and that the kitchen must close tomorrow morning. He asks Claude whether his replies should also appear where the whole staff will see them. In the partner-built Slack plugin from anthropics/knowledge-work-plugins, the slack-messaging skill covers this through `reply_broadcast`, the option that also posts a thread reply to the channel. The skill says to use it only when the reply contains information everyone needs to see.

By that test, the closure qualifies for `reply_broadcast`, because every member of staff is affected. The parking detail concerns only the people in the thread and stays an ordinary thread reply. This matches the skill's reason for replying in threads at all, which is keeping the main channel clean.